In a first prototype, a developer at a real-estate platform had Claude's uploads go straight into the listing's photo gallery. Agents saw photos appear before the server had checked them.

With Claude's file transfers, which use the experimental MCP File Uploads and Downloads extension (`io.modelcontextprotocol/files`), the fix is staging. Claude calls the tool twice, and Anthropic's servers send the bytes between the calls to an upload target URL that the MCP server returned. Each URL should point at its own randomly named place in a staging location, separate from where users see files. That place takes one write and enforces the size that the file declared.

No staged file is shown to users until Claude's second call succeeds. Three photos therefore get three random staging names, and they reach the gallery only after the second call's checks pass. Breaking changes to the extension are expected.